**Q: We have dozens of dashboards. Should I wire all of them into a Claude monitoring loop at the start?**

The first step in Claude Academy's AI-native SDLC playbook is narrower than that: the service owner or platform engineer picks one metric with a stable rolling baseline. The playbook's examples are CI test failure rate, post-deploy 5xx rate and PR cycle time.

The baseline is what the rest of the Stage 6 loop measures against. A deterministic script takes the mean of the last 30 days of hourly readings as the normal level, works out the standard deviation (σ), and sets control bands from both. It logs at 1σ and invokes Claude at 2σ and 3σ.